**Q: What do Anthropic's real-time prompt injection classifiers look at, and what happens on a hit?**

They are probes that scan content entering Claude's context window and flag potential prompt injection attempts, meaning adversarial commands planted in content the agent encounters. Anthropic describes them in its May 2026 article "Best practices for computer and browser use with Claude", which covers the Claude 4.6 family and Claude Opus 4.7. The probes work across multiple modalities: text hidden in page content, instructions embedded in images, and deceptive UI elements designed to trick the agent. When the probes identify an attack, Anthropic says, they adjust Claude's behavior. These classifiers are one of three defense layers, alongside training-time robustness and continuous red teaming.